**Exposing read-only data from an MCP server**

Some data should be available for an application to read, without being edited. A server built on the Model Context Protocol (MCP), which links Claude to data sources, exposes such read-only data as a resource. If a fixed, static URI identifies the data, the right kind is a direct resource. If parameters are needed, the developer defines a templated resource instead.